A publisher comparing a connector's tool calls in Claude Code with its tool calls in Cowork or in Claude can find those numbers separated by product, with other Claude products covered as well. The breakdown is available for connectors published in the Claude connector directory. It is labelled Usage by product and forms part of Claude's connector dashboard, which Anthropic announced on June 8, 2026, with public beta status.